Autumn is peak season for a school-photography company, and its engineers freeze risky changes until winter. Their automation has Claude operate desktop retouching software through `computer_20251124`, an earlier beta version of the computer use tool. Someone proposes swapping in the newer version name as a one-line edit.

That edit would not be enough, and it is not urgent either. When computer use left beta on the Claude API on August 19, 2026, as the `computer_toolset_20260801` toolset, the earlier beta versions remained available. The release did not force the company to move during its freeze.

Upgrading an existing integration changed two things: the shape of the request and the handling of tools. The toolset supported batch actions, several actions in one turn, so the code that executes Claude's actions needs review along with the code that builds requests. Anthropic published a migration guide, "Migrate from `computer_20251124`," to plan that work.